**Q: In plugin-dev, if I ask to "write a subagent", I get the agent skill and not the command skill. Correct?**

Correct. Anthropic's plugin-dev toolkit for Claude Code plugins gives each skill its own trigger phrases, the wording meant to load that skill, and "write a subagent" is listed for agent-development. That skill also triggers on phrases such as "create an agent", "add an agent", "agent frontmatter" and "autonomous agent". The command-development skill has a separate list: "create a slash command", "add a command", "command frontmatter", "define command arguments" and "organize commands". The two frontmatter phrases differ by one word, so "agent frontmatter" points to agent-development and "command frontmatter" points to command-development.